Two installer commands sit in the notes of a bakery chain's IT contractor, one short and one that asks for a secret. He has just deleted the saved address on the main Docker Compose server behind Claude Enterprise's access to the recipe database and must pick one now.

For a Claude Enterprise MCP tunnel with a setup-issued server certificate, setup runs immediately after `data/tunnel-domain` is removed on the first host. The choice depends on whether you hold a setup token for the correct tunnel. Without one, run only:

```bash
docker compose run --rm -T setup
```

With one, run this from the deployment directory and paste the token at the prompt:

```bash
(
  printf 'Setup token: '; read -rs API_TOKEN; echo
  export API_TOKEN
  docker compose run --rm -T -e API_TOKEN setup </dev/null
)
```

Should setup fail, correct the setup error and repeat the command.